**My understanding is that the code under `src/anthropic/_vendor/` in the Anthropic Python SDK shouldn't be patched in place. Is that right?**

Yes. In anthropic-sdk-python, `src/anthropic/_vendor/` holds vendored code, meaning packages copied in from an upstream project. The repository's CLAUDE.md says to re-copy such code from upstream rather than edit it. One step needs care when doing so: each vendored package has a `NOTICE.md` file that lists any local changes made to the copy. Those listed changes have to be carried over when the package is re-copied, so read that package's `NOTICE.md` as part of the update.